**The Context cost section in `/plugin`**

**Context cost** is a section of the details pane in Claude Code's `/plugin`. It appears when a user browses a marketplace's plugin list and selects a plugin from the official marketplace, and it shows the plugin's cost before installation. The section has two lines, `Every turn:` and `When invoked:`. It is limited to the official marketplace: a plugin in your own marketplace does not get one.